The workflow-versus-agent decision in a Claude API app comes down to how well the developer understands the task. A workflow is a series of calls to Claude through predetermined steps, so it suits a task whose exact flow the developer can picture. An agent gives Claude a goal and tools and lets it figure out the rest, so it suits cases where the task or its parameters are uncertain.